**Who fixes a Claude Code plugin whose manifest won't load**

The plugin's author has to resolve a corrupt or invalid `.claude-plugin/plugin.json`, and installation stays blocked until the file is repaired. A user who hits the error should send the message to the marketplace owner, meaning whoever runs the catalog that lists the plugin. An author who wants to find the offending path can get the same error from the shell, with that path included, by running `claude plugin validate <plugin-directory>`.